**Q: I've got scores from my embedding search and scores from BM25. Can't I just add them together and sort?**

Adding them directly won't work, because the two numbers come from different scoring systems. Vector search, which compares embeddings, returns cosine similarity scores. BM25, a lexical method that matches keywords, returns its own relevance scores. A value from one doesn't mean the same thing as a value from the other, so you can't simply combine them in a hybrid RAG pipeline.

The multi-index pipeline in Claude Academy's course on Claude with Google Cloud's Vertex AI gets around this with Reciprocal Rank Fusion (RRF). That method merges the lists by looking at the position each text chunk holds in each result list and setting the raw scores aside.